Copying an effort setting from the previous model gives no assurance of the same amount of thinking, since levels differ in meaning between models. A team moving to Claude Opus 5.6 should pick its level by experiment: take real tasks from the application, try them at several levels, and record quality, cost, and latency for each. The experiment's recommended first value for `output_config.effort` in the Messages API is `medium`.